An advice bot for hobby beekeepers streams its answers, and its developer has begun writing code that rebuilds each reply by hand: open a block on one event, fill it on the next, close it on the last. Automatic summaries of long chats add another block type to that bookkeeping.

The Python SDK already accumulates the message. When streaming with threshold compaction (Messages API beta `compact-2026-01-12`), which summarizes older context at a token threshold, the client calls `stream.get_final_message()` and stores its `content` as the assistant turn:

```python
with client.beta.messages.stream(
    betas=["compact-2026-01-12"],
    model="claude-opus-5-6",
    max_tokens=16000,
    messages=messages,
    context_management={"edits": [{"type": "compact_20260112"}]},
) as stream:
    message = stream.get_final_message()
    messages.append({"role": "assistant", "content": message.content})
```

An event loop for display can run before those two lines. Saving `message.content` whole preserves any `compaction` block, which must go back on later requests for the conversation to continue with the shortened prompt.